**I have a product manual as a PDF on disk and want Claude to summarize it from Rust. Should I extract the text myself, or squeeze it into an image block?**

PDFs have their own constructor in the Anthropic Rust SDK (beta): `DocumentBlockParam::from_pdf_bytes(bytes)`. Read the file into memory, pass those bytes, and place the block in a user message next to your instruction:

```rust
let turn = MessageParam::user([
    DocumentBlockParam::from_pdf_bytes(bytes).into(),
    ContentBlockParam::text("Summarize the setup steps."),
]);
```

The argument is the file's bytes as they are. Base64 encoding is handled by the SDK, just as it is for images, so your code needs no encoding step. Use `turn` as one of the messages in `MessageCreateParams::new`.